`capabilities` is one of two frontmatter fields in the example deployment-orchestrator agent of the sample `enterprise-devops` plugin, which appears in the plugin-structure skill of Anthropic's plugin-dev plugin. Its value is a YAML list of five items:

```yaml
capabilities:
  - Plan and execute multi-stage deployments
  - Coordinate service dependencies
  - Monitor deployment health
  - Execute automated rollbacks
  - Manage deployment approvals
```

Each entry is a short verb phrase naming a job the agent handles.